Obi is a freelance developer updating a client's repository. The old workflow caps how many turns Claude takes, picks a model, and lists which tools are permitted and which are forbidden, each on its own line. He needs to know what each line turns into.

In Claude Code Action v1.0, these v0.x inputs are deprecated and become CLI flags inside a single input, `claude_args`. The migration guide maps them as follows: `max_turns` becomes `--max-turns`, `model` becomes `--model`, `allowed_tools` becomes `--allowedTools`, `disallowed_tools` becomes `--disallowedTools`, and `mcp_config` becomes `--mcp-config`. Spelling matters here, since the two tool flags use camel case while `--max-turns` and `--mcp-config` use hyphens. With values taken from the guide's examples, a converted block looks like this:

```yaml
claude_args: |
  --max-turns 10
  --model claude-4-0-sonnet-20250805
  --allowedTools Edit,Read,Write
```